Changing tools partway through a conversation, and hooking Claude up to a browser or desktop of your own, are both things an agent might be built around. On Amazon Bedrock with Claude Mythos 5.2 or Claude Fable 5.2, neither is safe to assume. Anthropic's docs omit these models on Bedrock for mid-conversation tool changes and for the SDK classes that make the browser use and computer use connection. Fallback credit and the tool runner compaction helper are missing from the listings in the same way.